At the checkout step, the Claude for commerce shopping agent stages a summary, and the customer confirms that summary in your app. Stores that use a hosted checkout follow an extra rule: your back end returns the checkout URL, and the host renders it without passing it through the model. Claude for commerce is the open-source blueprint for building a shopping agent and a merchant agent on Claude.